**Q: In a Messages API response from Claude with the web search tool, how do I tell which results belong to which query?**

Match on the ID. When Claude searches directly, `content` holds blocks in order: an optional `text` block announcing the search, a `server_tool_use` block, a `web_search_tool_result` block, and then `text` blocks, where cited passages carry a `citations` array. The `server_tool_use` block has an `id` beginning `srvtoolu_`, the name `web_search`, and the `query` inside `input`. The result block repeats that ID in `tool_use_id` and lists `web_search_result` items in its own `content`.

```json
{
  "type": "server_tool_use",
  "id": "srvtoolu_01WYG3ziw53XMcoyKL4XcZmE",
  "name": "web_search",
  "input": { "query": "claude shannon birth date" }
}
```

The matching `web_search_tool_result` block carries `"tool_use_id": "srvtoolu_01WYG3ziw53XMcoyKL4XcZmE"`.